The `content_block_start` event in a Claude API stream marks the beginning of a content block and exposes that block's type as `event.content_block.type`, with values such as `thinking` or `text`. With summarized thinking on a model such as Claude Opus 5.6, a response in which Claude thinks has the thinking block and its summary first, then the text block with the answer. In the Python SDK, over a `stream` from `client.messages.stream(...)`:

```python
for event in stream:
    if event.type == "content_block_start":
        print(f"\n[{event.content_block.type}]")
```